**The Data retention page in the Claude Console**

`platform.claude.com/data-controls/retention` is where a Legacy ZDR (legacy zero data retention) organization enables 30-day retention for a workspace, so that it can use Covered Models such as Claude Opus 5.6.

1. Pick the workspace from the dropdown at the top.
2. Select **Standard data retention** and click **Save**. Some organizations, such as those approved for Enterprise Frontier Safeguards, see it named **Anthropic managed**.
3. Accept the terms in the confirmation dialog; retention turns on only after that.
4. Reload and confirm the selection. Covered Model requests then succeed.

Don't send protected health information through this workspace if the Business Associate Agreement covers it only under ZDR.